**Q: How do I tell identity-provider groups from ones an admin made by hand? Using Terraform with Anthropic.**

Check `source_type`. In the Anthropic Terraform provider (`anthropics/anthropic`, in public beta), each entry in the `items` list of the `anthropic_rbac_groups` data source has this read-only String, which records how the RBAC (role-based access control) Group was created. It has two available values:

- `"direct"` marks a group that was created directly, for example in the organization's admin settings.
- `"scim"` marks a group that was provisioned by the identity provider.

To pick out the groups that came from your identity provider, select the entries whose `source_type` is `"scim"`. A group that an admin made in the admin settings shows `"direct"`.